**MCP elicitation in Claude Code**

MCP elicitation is the ability of an MCP (Model Context Protocol) server to request structured input in the middle of a task. Claude Code added support for it in version 2.1.76 on March 14, 2026, presenting the request as an interactive dialog with form fields or a browser URL. Two new hooks came with it, `Elicitation` and `ElicitationResult`, for intercepting and overriding responses before they are sent back.